**No aggregation predictor installed here. What does Binder Gauntlet do then?**

It falls back on a heuristic and labels the result "heuristic only". The developability reference of Anthropic's Binder Gauntlet skill uses sliding-window mean hydrophobicity (Kyte–Doolittle scale, window 5–7) together with β-propensity, and flags windows that are high in both and not buried in the model. If Aggrescan3D, CamSol, TANGO/WALTZ or NetSolP is installed, and licensed where required, Claude is told to run it and say which was used. On licensing, the reference notes that TANGO, CamSol and NetMHCIIpan carry academic/commercial restrictions, while Aggrescan3D standalone and NetSolP are openly distributed.